Ken, a technical writer, wants Claude Code to save drafts into a notes folder beside his repository. Each attempt is refused because `permissions.blockWritesOutsideWorkingDirectories` is on, so he has been pasting the text over by hand.

That setting blocks writes outside the session's working directories, so the fix is to add the folder. For an existing directory that contains the path, he runs `/add-dir <directory>` at the Claude Code prompt, or passes `--add-dir <directory>` when starting Claude Code. To keep the folder writable in every session, he lists it under `permissions.additionalDirectories` in his user settings; managed settings work as well.

One exception is a Claude Code settings file such as `~/.claude/settings.json`. Adding its directory doesn't help, because Claude Code then refuses the write as a settings file. Ken edits that file himself.